# Checklist: moving a memory-backed agent from cloud to self-hosted

Use this list when a Claude Managed Agents workload that relies on memory stores (beta, persistent text documents shared across sessions) is about to run on a self-hosted environment.

1. **Confirm the platform allows it.** Sessions on self-hosted environments can't use memory stores on Claude Platform on AWS or on Claude Models on Google Cloud (Anthropic managed).

2. **Leave the attachment code alone.** Cloud and self-hosted sessions attach stores identically, through the `resources` array at session creation. The timing rule carries over as well: no store can be added to or removed from a session once it is running.

3. **Remove other resource types.** A self-hosted environment accepts `memory_store` resources and nothing else, so file resources have to come out of the array.

4. **Look for code that assumes a live mount.** In a cloud sandbox, the agent's writes under a store's mount path are persisted to the store and kept in sync across the sessions sharing it. A self-hosted sandbox holds a local copy that the environment worker downloads before the agent's tools run and then syncs. The store, and any other session, receives a change only when a sync happens.

5. **Replace hand-built paths.** A mounted store lives under `/mnt/memory/`, in a directory whose name is the display name lowercased, with every run of non-alphanumeric characters turned into one hyphen. "Demo Memory" becomes `/mnt/memory/demo-memory/`. Take the exact location from the `mount_path` field of the session's memory-store resource instead of rebuilding the slug.

6. **Check the agent's tools and write targets.** The agent toolset must be enabled, since the agent reads and writes memory with it. Writes belong under a store's own mount path; in the mounted layout, other paths under `/mnt/memory/` fail because that parent directory is read-only.